On a personal Claude plan, **Share** doesn't give a plugin to other people. It either offers an upgrade to a Team plan or isn't shown at all. Sharing a plugin you created or uploaded with specific people requires a Team or Enterprise plan, where **Share** lets you add members of your organization by name or email address in claude.ai or the desktop app.